A product manager named Hana is writing a short explanation of a new feature for customers. She assumes that her company's tooling for checking work against buyer research is meant only for the marketing department, and she wonders whether her task falls within its scope.

It does, according to the description of `validate-gtm-output`, a skill included in the GetWhys plugin for Claude. The skill grounds go-to-market (GTM) work in four kinds of GetWhys material: real buyer interviews, personas, brand voice, and messaging frameworks. Its description says to use it "for ANY GTM task or question" and names four areas: marketing, sales, product, or customer-facing. Hana's explanation is both product work and customer-facing work, so it sits inside that stated range. She gets the skill by adding the GetWhys plugin from the Claude marketplace on claude.com, using the "Add to Claude" link on its page.